**Hooks in Claude Code mods**

A hook, in a Claude Code mod, is an event handler. It is a function that Claude Code runs whenever a named event happens. The events include tool calls, submitted prompts, model requests, and the start or end of a session. A mod registers each hook by calling `on(eventName, handler)` with the event's name and the function to run. This JavaScript registers a hook for tool calls that passes each event on unchanged:

```javascript
on('tool.call', async ($, e, next) => {
  return next(e)
})
```